**Where the breakpoint lands when the summary block is marked for caching**

The breakpoint sits directly after the summary text, ahead of the new turns that follow it in `messages`. This matters for a coding agent that compacts its history and then opens each later request with the same summary. In the Claude Messages API, that summary is the `compaction` block from on-demand compaction, a beta feature whose `compact-2026-09-04` header is required on every request carrying the block. The field to set on the block is `cache_control`, from prompt caching.